Creating docs, slides, spreadsheets and PDFs, signing in through single sign-on (SSO) with domain capture, and handling billing and administration centrally are all features of one Anthropic plan for nonprofits: the Claude for Nonprofits Team plan. Guides and docs written for nonprofits are part of it too, as are nonprofit plugins and the Claude for Nonprofits skills, which arrive already installed. Seats on this plan cover Claude as well as the coding tool Claude Code.